**One snippet that compiles, please**

*The nested structs keep defeating me. Could someone paste a whole working call that asks my Claude Managed Agents session to review our auth module, using the Anthropic Go SDK?*

Here it is, assuming `client`, `ctx`, `err` and an existing `session` are in scope:

```go
_, err = client.Beta.Sessions.Events.Send(ctx, session.ID, anthropic.BetaSessionEventSendParams{
    Events: []anthropic.BetaManagedAgentsEventParamsUnion{{
        OfUserMessage: &anthropic.BetaManagedAgentsUserMessageEventParams{
            Content: []anthropic.BetaManagedAgentsUserMessageEventParamsContentUnion{{
                OfText: &anthropic.BetaManagedAgentsTextBlockParam{
                    Text: "Review the auth module",
                },
            }},
        },
    }},
})
if err != nil {
    panic(err)
}
```

The doubled braces come from slices holding one element each: one event in `Events`, one block in `Content`. The first return value is discarded here, but `err` gets checked. If you plan to stream the agent's reply, open the event stream before running this call, because earlier events are not delivered on it.